At a large retailer, platform engineer Wei wrapped every admin call in a loop that waits and tries again. One approval keeps cycling through the loop and fails the same way each time.

The call goes to the Admin API's Approve Connector Request endpoint (`POST /v1/organizations/connector_requests/{directory_connector_id}/approve`), which enables a directory connector and approves the members waiting on it. Its response is HTTP 400 with error code `too_many_connector_requests`. There are more connector requests than the endpoint can read in one call, and retrying will not help.

Wei should exclude this code from the retry loop and read the error message, which says which filter, if any, narrows the call. The code appears in `error.details.error_code`. This endpoint belongs to the beta Connectors API (`anthropic-beta: ce-connectors-2026-09-16`), offered to Claude Enterprise organizations only and not to those with HIPAA readiness enabled.